A product manager at a mobile game company has been asked by his director a simple question: if the team links its AI assistant to its project workspace, what will the assistant be able to reach? The team keeps its work in ClickUp and uses Claude.

He finds the answer on ClickUp's listing in the Claude marketplace. According to that listing, the ClickUp connector "enables secure, real-time interaction between AI agents like Claude and your ClickUp workspace." The listing also says that the connector links AI tools directly to ClickUp tasks, docs, Chat and more, with AI-driven automation as the purpose. In his note to the director, he reports tasks, docs and Chat as the areas named explicitly, and he marks "secure" and "real-time" as the listing's own description.